It is late afternoon, and a logistics analyst must decide whether her delivery-time study can go to the warehouse managers tonight or has to wait.

The validate-data skill in Anthropic's Data Analyst plugin ends its workflow with a confidence assessment on a three-level scale. "Ready to share" means the analysis is methodologically sound, calculations are verified and caveats are noted; there may be minor suggestions, but nothing blocking. "Share with noted caveats" means it is largely correct but has specific limitations or assumptions that must be communicated to stakeholders, and the required caveats are listed. "Needs revision" means specific errors, methodological issues or missing analyses were found that should be addressed before sharing, and the required changes are listed in priority order.

She runs `/validate-data` on the study. The first rating lets her send it, the second means attaching the caveats, and the third means fixing it first.